**Q: The model passed my MCP tool a basket ID that has already expired. Should I throw a JSON-RPC error?**

Return a tool execution error instead. The non-normative design guidance in Model Context Protocol (MCP) specification 2026-07-28 says a call made with an expired or unknown state handle (the ID a creation tool returned earlier) should produce a tool execution error that says so. The model can then recover by creating a new one.

A tool execution error is a tool result with `isError: true`. The message wording below is illustrative:

```json
{
  "jsonrpc": "2.0",
  "id": 4,
  "result": {
    "resultType": "complete",
    "content": [
      {
        "type": "text",
        "text": "Basket bsk_a1b2c3 has expired. Create a new basket."
      }
    ],
    "isError": true
  }
}
```

JSON-RPC errors are for protocol errors such as an unknown tool, which models are less likely to fix.